**Delete chat: effects on listings, messages, and attachments**

Delete chat is the Claude Compliance API endpoint that hard-deletes one claude.ai chat for a Claude Enterprise organization. After it succeeds, list responses stop including the chat, and no restore is possible. The chat's messages are deleted too, along with any files attached to those messages. Some related content can still remain, such as code artifacts that Claude created in the chat. Calling the endpoint requires a Compliance Access Key with the `delete:compliance_user_data` scope.